**How much can I get done on self-hosted Claude Managed Agents with only a browser? I'd like to skip installing an SDK for now.**

Quite a lot. The console that your self-hosted Claude Managed Agents server serves lets you create agents and run sessions, and it's also where you can manage environments, credential vaults, memory stores, and skills. None of that calls for an SDK or a CLI. One limit to know: environments are created by administrators.

When you later want to script or automate the same work, call the API on the self-hosted server, either from your own code or with the `ant` CLI.